**Decision guide: should this check become a custom category?**

Use these questions before adding a category to the Claude Code Security Reviewer Action (`anthropics/claude-code-security-review`), the GitHub Action in which Claude audits code changes. A custom category is an organization-specific group of vulnerabilities added to the default audit.

**Is it already covered?** Compare it with the five defaults: Input Validation (which includes SQL injection, command injection and XXE), Authentication & Authorization, Crypto & Secrets Management, Injection & Code Execution, and Data Exposure. If it duplicates one, leave it out. Avoiding duplicates is one of the five best practices in the action's documentation.

**Is it particular to your organization?** The documentation traces such concerns to the technology stack (GraphQL, gRPC, specific cloud providers), compliance requirements (GDPR, HIPAA, PCI DSS), industry-specific vulnerabilities (financial services, healthcare), and custom frameworks and libraries.

**Is it relevant to this codebase?** Keep the list focused and add only categories that apply.

**Which kind is it?** The suggested kinds are technology-specific checks for your stack, compliance-focused categories for regulatory requirements, and business-logic categories for domain-specific vulnerabilities.

**Can you describe it well?** The three remaining best practices are to be specific about what constitutes each vulnerability, to explain why it is a vulnerability in your environment, and to describe specific attack scenarios where possible.

**Do you need a model to follow?** The documentation points to `examples/organization-specific-scan-instructions.txt`, which customizes Claude Code to look for industry-specific weaknesses. It covers compliance checks (GDPR, HIPAA, PCI DSS), financial services security and e-commerce specific issues.